**`Authorization` and `X-Api-Key` in the `ant` CLI**

`Authorization` is the header in which the `ant` CLI sends your Claude API key. To send the key in `X-Api-Key` for a proxy or gateway that requires it, add the line `X-Api-Key: <key>` to `ANTHROPIC_CUSTOM_HEADERS`, the environment variable for extra request headers (available in the latest version of `ant`). Then unset `ANTHROPIC_API_KEY` and `ANTHROPIC_AUTH_TOKEN` so that the CLI does not also send `Authorization`.